A company's own design system stays authoritative even after it has been indexed for prototyping, and StackBlitz chose that arrangement on purpose. Teams make changes on their end and can then reindex, which leads the design system agent to update incrementally. What they browse afterward is a single library of their pages, sections and components, and that library lives inside Bolt, StackBlitz's vibe coding tool.